A Claude skill managed with the Anthropic Terraform provider can carry a label that differs from the `name` in its `SKILL.md`. The label must fit on one line and cannot exceed 255 characters, and without one the `SKILL.md` name is used. Editing the label later forces the skill to be replaced, which removes all of its published versions. On the `anthropic_beta_skill` resource, the optional argument for this label is `display_name`.

```terraform
resource "anthropic_beta_skill" "from_directory" {
  display_name = "House SQL style"

  dynamic "file" {
    for_each = fileset(path.module, "runbooks/**")
    content {
      path   = file.value
      source = "${path.module}/${file.value}"
    }
  }
}
```